**`e.resume` on `agent.spawn` events**

`e.resume` marks an `agent.spawn` event in a Claude Code mod as a resumed run, and its value is `{ agentId }`. In Claude Code v2.1.299 or later, the `agent.spawn` hook runs when a subagent that finished or stopped is about to run again, such as when Claude sends it a message with the `SendMessage` tool. A hook that counts subagents should skip these events so a resumed subagent isn't counted again.

```js
if (!e.resume) count += 1
```